**Does fine-tuning Claude change the model, or just the prompt?**

*I pictured fine-tuning as my examples being pasted into each request behind the scenes. Is that what happens with legal summaries?*

No, the model itself changes. When you perform fine-tuning, the Claude model is retrained on your curated dataset, and that retraining adjusts its weights and parameters. For legal summarization, the dataset holds original legal documents together with your corrected summaries. The retraining helps Claude adapt to the specific requirements of your legal domain, and it improves the model's ability to summarize documents according to your standards. This is the third of four steps, after identifying errors and curating the dataset. Amazon Bedrock is currently the only place to do it.